Consider a report generator in which `claude-opus-5-6` thinks about a question, calls a tool, receives the tool's result and then writes its answer. Of those four pieces, only the answer has to fit the developer's response schema. The thinking stays free-form, and the tool call and tool result lie outside that schema too. This is the scope of JSON outputs, the structured outputs feature configured with `output_config.format` on the Claude API.